Who declares the API version on a call to the Claude API depends on how the call is made. With Anthropic's client SDK, the library handles it automatically. Without the SDK, the application has to include the version itself on each request it sends, since the Claude API requires it. The header that carries this information is `anthropic-version`, and a valid example is `anthropic-version: 2026-10-21`.